Designer-turned-founder Ingrid has built a spreadsheet of 200 tickets and plans to present it to investors and staff as the direction for the year. A colleague tells her that nobody will find the story in it.

The roadmap-update skill in Anthropic's product-management plugin explains what went wrong. It states: "A roadmap is a communication tool, not a project plan." The skill says to keep a roadmap at the right altitude, meaning the right level of detail, and defines that level as themes and outcomes, not tasks.

Ingrid can fold her tickets into a few themes and state the outcome each is meant to produce. A task such as resizing a signup button drops out of view, while a theme such as smoother onboarding stays. The skill's workflow allows grouping items by theme or goal if the user prefers.